When several Model Context Protocol features are deprecated in one specification revision, their deprecation SEPs may have landed at different times, yet implementers have a single earliest removal to track for the group. Earliest removal means the first revision in which a Deprecated feature is eligible to be removed. The shared point exists because the countdown starts from the revision's release instead of from each SEP's landing date. That choice of anchor for the deprecation clock was made in SEP-2596, created 2026-04-17 and now Final.